An invoice-extraction service built on the Claude API has two candidate prompts, and its developer is about to run 400 test invoices through both. The grader, the function that turns each output into a score, is new, and nobody has read what it rejects.

Claude Platform's eval guidance calls for a spot-check of the failures first. The developer reads a handful of outputs that the grader marked wrong and decides, for each, whether the model erred or the grader did. If more than roughly one in ten look like grader errors, the grader gets fixed before any full pass.

Suppose four of twenty rejected invoices had the right total written with a thousands separator. That is well over the threshold. Running the full comparison anyway would partly measure which prompt happens to match the grader's blind spots instead of which one extracts invoices better.